# Code review: a `canUseTool` callback in the TypeScript Agent SDK

The submitted options guard an in-process MCP server, `records`, created with `createSdkMcpServer()`. The array `remembered` and the function `askUser` belong to the app.

```typescript
mcpServers: {
  records: {
    ...records,
    tools: [{ name: "delete_record", permission_policy: "always_ask" as const }]
  }
},
allowedTools: ["mcp__records__*"],
canUseTool: async (toolName, input, { suggestions }) => {
  if (toolName === "Bash") return { behavior: "deny" };
  if (!(await askUser(toolName))) return { behavior: "deny", message: "Declined" };
  remembered.push(...(suggestions ?? []));
  return { behavior: "allow", updatedInput: input, updatedPermissions: remembered };
}
```

**The first denial is incomplete.** A deny result must carry a `message` string; only `interrupt` (boolean), `toolUseID` and `decisionClassification` may be dropped.

**That denial should be classified.** The `source` reported by the `tool_decision` event is chosen through `decisionClassification`, which accepts `"user_temporary"`, `"user_permanent"`, `"user_reject"` or `"config"`. Nobody is prompted on the Bash branch, so `"config"` fits, provided the app runs Agent SDK v0.3.336 or later:

```typescript
return { behavior: "deny", message: "Bash is disabled", decisionClassification: "config" };
```

**`remembered` grows without bound.** Past 4,096 items, counting each update plus each entry in its `rules` or `directories` list, Claude Code rejects the result as invalid and denies the call. The message then ends with `updatedPermissions may hold at most 4096 updates, rules and directories in all.` Returning only the current `suggestions`, or otherwise staying at 4,096 or fewer, avoids this.

**The policy needs support in `auto` mode.** With Agent SDK v0.3.301 and Claude Code v2.1.301 or later, `always_ask` routes `mcp__records__delete_record` to the callback despite the wildcard. The auto mode classifier could approve the call first, unless the `tool()` definition passes `{ annotations: { destructiveHint: true } }`. The annotation is a fix for `auto` mode; `plan` and `bypassPermissions` modes can also approve the call before the callback.